A contributor tidying the claude-agent-sdk-python repository planned to give the publishing file a clearer name and asked whether anything outside GitHub depended on it. Something does. The `claude-agent-sdk` project uses PyPI trusted publishing, and on PyPI it trusts `build-and-publish.yml`, the reusable workflow whose `publish` job does the upload, in the `production` environment.

PyPI checks the workflow that runs the upload job, not the one that called it. For that reason the two callers, `publish.yml` for manual releases and `auto-release.yml` for automatic ones, need no entry of their own.

Three changes need the matching change on PyPI: renaming `build-and-publish.yml`, moving the upload to another workflow, and moving it out of the `production` environment. The contributor's rename was the first of these, so it had to be paired with an update on PyPI.